**Q: Shape of the reply when reading an MCP resource? Is it just a string?**

It is a structured result. This example `resources/read` response comes from the Model Context Protocol (MCP) 2026-07-28 specification:

```json
{
  "jsonrpc": "2.0",
  "id": 2,
  "result": {
    "resultType": "complete",
    "contents": [
      {
        "uri": "file:///project/src/main.rs",
        "mimeType": "text/x-rust",
        "text": "fn main() {\n    println!(\"Hello world!\");\n}"
      }
    ],
    "ttlMs": 60000,
    "cacheScope": "private"
  }
}
```

The result carries `"resultType": "complete"` and a `contents` array. The item in this example has `uri`, `mimeType` and `text`, and the file's source code sits in `text`. Alongside them are the caching fields `ttlMs` and `cacheScope`, which this example sets to 60000 and `"private"`. Those two values are illustrations from this one response.